Syncing a UI to spoken words was something Thariq Shihipar of Anthropic wanted without knowing whether it could be done. His way to find out was a prototype: he requested a trial video from Claude, made from a transcription and Remotion. The experiment was part of editing the launch video for Claude Fable, which he describes in "A field guide to Claude Fable 5: Finding your unknowns," published on July 6, 2026.